**My cache token counts in Claude Code never move off zero on Bedrock. I thought prompt caching worked everywhere. Did I break something?**

Possibly not. Prompt caching may not be available in all Amazon Bedrock regions, so Claude Code can show zero cache tokens because of where it runs. When the counts stay at zero, check the supported models, regions, and limits for prompt caching in the Amazon Bedrock documentation: https://docs.aws.amazon.com/bedrock/latest/userguide/prompt-caching.html#prompt-caching-models

Running `/status` in Claude Code shows the AWS region it resolved, which is the one to compare against that list. Also confirm that `DISABLE_PROMPT_CACHING=1` isn't set in your environment, since that variable turns prompt caching off.